**Must my client return results for the agent's `bash` calls?**

*I'm used to running tools myself and posting the output back. Is it the same for built-in tools on self-hosted Claude Managed Agents?*

No. Built-in tools such as `bash` run on a worker that serves the session's environment, and these calls normally don't pause the session at all.

The exception is a call that no worker picks up. After about 3 minutes, the session pauses with the stop reason `requires_action` until a worker returns the result. Even then your code has nothing to answer. Keep the event stream open, and the turn resumes when a worker runs the call. The server can close a stream after 10 minutes with no events, so a long wait may call for reconnecting.

Your code answers only custom tool calls and requests to confirm a tool call.